Replicant MCP, an Android MCP server in the Claude marketplace, lets a developer run Android tasks through natural conversation with Claude. Builds and tests go through Gradle. Emulators and devices are managed via ADB, while UI interactions are automated through accessibility services. The server also captures screenshots and analyzes logcat output, the log stream from Android devices.